A bicycle repair shop owner named Tomás wants to know when each part on his shelves will run out, and his spreadsheet has gaps. The inventory-planner skill in Anthropic's Small Business plugin handles three kinds of gap differently. A SKU or item ID is needed for everything, so a part without one cannot be processed. Units sold, by date, are needed for velocity, the rate at which an item sells. If they are missing, there is no velocity and no stockout date, and the item is flagged. Stock on hand is needed for days of cover, meaning how long the current stock will last. A part with no stock figure is also flagged, because velocity alone cannot tell Tomás when it runs out.